Shoppers at Tomasz's online tea store keep filling their baskets and leaving without paying. He wants a message for them, another for people who have just bought, and one for customers who have gone quiet.

All three depend on where a customer stands or on what the customer did, and that is the purpose of `design-lifecycle-email`, a skill in the Email Design & Copy - Automations.app plugin for Claude. It is meant for messages that depend on lifecycle stage or a customer event. The skill both designs and writes finished responsive HTML for six kinds of email: welcome, onboarding, trial activation, abandoned cart, post-purchase and win-back. Tomasz's three requests map to abandoned cart, post-purchase and win-back.